Experimental implementations and their evaluation results may get a dedicated place in the repository of the Model Context Protocol's Progressive Disclosure Working Group. The idea is at the proposed stage and has not yet been assigned a champion. It appears in the group's work agenda under the title "Experimental findings repo section".